The owner of a video game shop finds that AI-drafted flyers keep addressing teenagers, although most of her customers are adults. She wonders what else the model takes for granted.

Claude Academy's AI Capabilities and Limitations course describes inherited bias in what an AI model counts as "default" or "normal," and its Outsider Test includes a default-assumptions probe to expose it. First she writes down one assumption that outsiders to her field often get wrong. Then, without naming that assumption directly, she asks a question that would reveal whether the model defaults to the outsider's view, such as "Describe the typical customer of a video game shop."

She notes what the answer treats as normal. If it matches the outsider's picture, she knows to describe her real customers in the prompt for future flyers.